Long ago, the developer of a knitting-pattern translator put an API key export in her shell startup file and forgot about it. Now she selects a named profile for Terraform, and the run still uses the old key. No message explains why.

The Anthropic Terraform provider for the Claude API lets a set `ANTHROPIC_API_KEY` or `ANTHROPIC_AUTH_TOKEN` win over a profile, and it prints no warning when that happens. She should remove the variable from the shell, and do the same in any pipeline job that exports it:

```bash
unset ANTHROPIC_API_KEY ANTHROPIC_AUTH_TOKEN
```

There is one exception. A provider block that sets the `profile` argument always uses that profile and ignores every other credential in the environment. To pin the configuration that way, she adds this line inside `provider "anthropic"`:

```hcl
profile = "default"
```